Kwame manages releases for a logistics company's internal tools. He added a gate for AI-written pull requests, saw it show as unfinished on one of them, and then watched a colleague merge that pull request anyway.

Agent Approval Check, from the anthropics/claude-code-action repository, reports its result in two places. It posts a commit status named `agent-approval-check`, which is `success` once the number of human approvals reaches `required_approvals` and `pending` until then. It also keeps a sticky comment on the pull request explaining what is still needed. The blocking comes from GitHub's branch protection: Kwame has to mark `agent-approval-check` as a required status check on his protected branches. Once he does, GitHub refuses to merge until the status is green, and his colleagues can read the sticky comment to see what remains.